The Unwrap plugin for Claude has segment and filter tools among the 24 on its Claude marketplace listing. Two carry the word segment in their names, `search_segments` and `list_segment_field_values`, and one carries the word filter, `discover_filter_schema`. Unwrap is a plugin for searching and analyzing customer feedback, and its listing says that users can filter by metadata.